Rule 9 of the QuickDesign CLI skill makes Claude stop a multi-segment video plan after segment 1 and wait for the user's visual approval before rendering segments 2..N. The reason is voice continuity: audio extracted from segment 1 is passed to every later segment through the `--reference-audio` flag of the `quickdesign` CLI, which locks that audio in. According to the skill, a wrong voice, a wrong avatar identity, a mispronounced word or off-brand framing in segment 1 is then inherited by each of the remaining segments.